A logistics developer named Tomás has a shipment-tracking server that pauses to ask users for a warehouse name. Sometimes a client's follow-up arrives as broken JSON, sometimes it doesn't match the schema, and occasionally his own code fails internally. He has been replying to all three with the same question again and wonders whether that is right.

Under the Model Context Protocol (MCP) specification version 2026-07-28, his server's follow-up questions use the Multi Round-Trip Requests (MRTR) pattern, in which the client retries its original request with the requested input. MRTR classes malformed JSON, an invalid schema and internal server errors as protocol errors. For these, the server SHOULD send a JSON-RPC error response that carries an appropriate error code and message. Tomás changes those three paths so that each returns such an error in place of the repeated prompt.